**The GitHub Action log for a Claude Code Action run**

The GitHub Action log for Claude's run is the debugging tool that the FAQ of Claude Code Action (`anthropics/claude-code-action`) recommends in its troubleshooting answers. That log holds the full execution trace. Anyone who wants to find out what Claude is doing while it handles a pull request or issue through the action should check it.